**Q: How many skills come with the Rill plugin, and what are they called?**

The Rill plugin in the Claude marketplace includes eight specialized skills, which its listing says cover the full development workflow of the Rill business intelligence platform. They are:

- `rill-development`, for project structure and development patterns
- `rill-model`, for data models
- `rill-metrics-view`, for semantic-layer metrics views
- `rill-explore`, for interactive explore dashboards
- `rill-canvas`, for free-form canvas dashboards
- `rill-connector`, for connector configuration
- `rill-rillyaml`, for project-level settings
- `rill-theme`, for theming

All eight belong to the one plugin, and they load automatically during work on Rill project files.